Two aquariums under one owner each have their own path from Claude to a water-quality server. After a shared engineer reconfigured the north site, its log began repeating `invalid credential`, while the south site carried on normally.

Each path is an MCP tunnel in Claude Enterprise, and this tunnel client message can mean the install and its tunnel don't match. Two mismatches are worth testing:

- **The tunnel ID differs from the tunnel's page in claude.ai.** Follow the procedure to correct the wrong tunnel domain or ID.
- **The connect token belongs to another tunnel.** Replace the connect token.

Suppose the north install was given the south tunnel's token. That old token is listed on the south tunnel's page, not the north's. Revoke it only if no install there uses it; if the south site runs on that same token, leave it alone.